**Q: Is reg-gap-analysis also meant for a rule we only just heard about, even if it isn't brand new?**

Yes. The skill, part of the ai-governance-legal plugin in anthropics/claude-for-legal, is meant both for when an AI regulation moves and for when a team learns about one it missed. Its description also lists what should bring it into use. One trigger is the user pasting regulatory text. The others are phrases such as "new reg just dropped", "does [regulation] affect us", "gap analysis for EU AI Act" and "compliance check against [AI law or guidance]". The bracketed parts stand for whichever law or guidance the user names.